Claude Platform on AWS bills through AWS Marketplace, and Claude in Microsoft Foundry bills through the Azure Marketplace. Both use Claude Consumption Units (CCUs), an invoicing unit priced at $0.01 USD. For Claude Platform on AWS, the AWS bill shows a single CCU line item. For Claude in Microsoft Foundry, the Azure bill likewise shows one CCU line item.